The same workspace can serve Claude Opus 5 requests and reject Claude Fable 5.2 requests. One cause is retention. Claude Opus 5 is available under a legacy zero data retention arrangement (Legacy ZDR), but the newer model is excluded from such arrangements without Anthropic's express authorization. On the Claude API, the rejection takes the form of a 400 `invalid_request_error`, returned whenever the organization or workspace lacks the 30-day data retention that `claude-fable-5-2` requires.